**`STREAM_CLOSE_REQ` (msg_type 21) in Zoom RTMS**

`STREAM_CLOSE_REQ` is the graceful-close control message in Zoom RTMS. A backend sends it on the signaling socket with `msg_type: 21` and the stream's `rtms_stream_id`, so the stream does not stay open until external stop events arrive. The Zoom plugin's RTMS troubleshooting guide, in Anthropic's knowledge-work-plugins repository, shows it this way:

```javascript
signalingWs.send(JSON.stringify({
  msg_type: 21, // STREAM_CLOSE_REQ
  rtms_stream_id: streamId
}));
```

The app treats `STREAM_CLOSE_RESP` as acknowledgement and then continues with its local cleanup.